**Planning a story with Claude before drafting it**

To get planning ahead of prose in a hidden-talent story, a prompt can first ask Claude to come up with three talents that would create dramatic tension. Next it asks Claude to choose the most interesting one, and then to outline a pivotal scene in which that talent is revealed. The fourth request is to brainstorm types of supporting characters that could increase the impact. This four-part sequence is the example of process steps in Claude Academy's Building with the Claude API course.